**`options.headers` in the Anthropic TypeScript SDK**

`options.headers` is merged last in the Anthropic TypeScript SDK (`@anthropic-ai/sdk`). As a result, an explicit `anthropic-beta` header from the caller wins. The `parse` method adds one value itself:

```
structured-outputs-2025-12-15
```

Both behaviors are recorded in the CLAUDE.md of the anthropics/anthropic-sdk-typescript repository.